The founder of a podcast-notes service summarizes transcripts every night and needs a cost estimate before choosing a Claude model. Nobody reads the summaries until morning.

Base prices per million tokens (MTok) for the latest models are:

| Model | Input | Output |
| :-- | :-- | :-- |
| Claude Fable 5.2 | $8 | $40 |
| Claude Opus 5.6 | $4 | $20 |
| Claude Sonnet 5.6 | $2 | $10 |
| Claude Haiku 5.5 | From $0.10 | From $0.50 |

Suppose a night's work is 10 million input tokens and 1 million output tokens. On Claude Sonnet 5.6 that is $20 plus $10, or $30 at base price.

Batch API requests are 50% off, so sending the same job through the Batch API brings it to $15. The Claude Haiku 5.5 figures are starting prices, so an estimate built on them is a lower bound for base-price requests.